To tell from Terraform whether an Anthropic Workspace is archived, check `archived_at`: it holds an RFC 3339 datetime string for an archived Workspace and `null` otherwise. The creation time, `created_at`, uses the same format. A Workspace's identity is in `id` and `name`, its Anthropic Console hex color in `display_color`, and its encryption details in `compartment_id` and `external_key_id`. The rest are `tags`, `user_profile_id`, `data_residency` and `inference_data_privacy`. All of these are read-only attributes on each entry of `items`, returned by the Anthropic Terraform provider's `anthropic_beta_workspaces` data source.